**Code review: an orchestrator that may bypass its cheap worker**

A pull request adds this Python orchestrator on Claude Managed Agents (beta `managed-agents-2026-04-01`). Its stated goal is that all web reading runs on a cheap worker agent while the frontier model only plans.

```python
orchestrator = client.beta.agents.create(
    name="search-orchestrator",
    model="claude-fable-5-1",
    multiagent={
        "type": "multiagent_20261001",
        "subagents": {
            "type": "enabled",
            "predefined_agents": [{"type": "agent", "id": worker.id}],
        },
    },
    betas=["managed-agents-2026-04-01"],
)
```

**Approved: the worker listing.** The worker (a subagent) is a normal agent with its own model, tools and system prompt, and the entry in `predefined_agents` is what allows the orchestrator to delegate to it.

**Blocking: two defaults are still active.** The `multiagent_20261001` type turns on inline agents and workflow runs unless told otherwise. An inline agent is one that the orchestrator defines itself, and it would run on the orchestrator's model, here `claude-fable-5-1`. A workflow run is a program written by the orchestrator and executed by the server to run many agents and combine their results. Either route can place work on agents other than `worker`, so the goal is not guaranteed. Both must be disabled:

```python
multiagent={
    "type": "multiagent_20261001",
    "subagents": {
        "type": "enabled",
        "inline_agents": {"type": "disabled"},
        "predefined_agents": [{"type": "agent", "id": worker.id}],
    },
    "workflows": {"type": "disabled"},
},
```

**Comment: later edits to the worker.** The orchestrator takes a snapshot of `predefined_agents` at the time it is created or updated. Whoever changes the worker's definition afterward has to update or recreate the orchestrator as part of the same change.